**A tour of four Claude Console pages for Claude Models on Google Cloud (Anthropic managed)**

Claude Models on Google Cloud (Anthropic managed) is the Claude API run by Anthropic and reached through a Google Cloud project. Most questions about its capacity and spending are answered in the Claude Console.

**Rate limits** (`platform.claude.com/spending/rate-limits`). Anthropic manages the rate limits for this offering, and this page lists the ones that apply to your organization. Programs can read them through the Rate Limits API. The badge in the header says **Custom tier** for every organization on this offering, so it tells you nothing about your usage tier.

The **Request higher limits** button sits at the top right. Your organization can send its form once every 24 hours, and Anthropic Support answers at the one address in **Contact email**. An organization with HIPAA readiness, a zero data retention (ZDR) arrangement, or customer-managed encryption keys (CMEK) turned on can't use the form. It sees **Contact sales**, or gets an error on sending.

**Spend limits** (`platform.claude.com/spending/spend-limits`). Here you see your tier's monthly spend cap and set lower limits. **Monthly spend limit** displays the tier's cap until you enter your own value, or **No limit set** if the tier has no cap. Every limit needs at least one recipient for spend limit emails, and the Console asks for one if none has been added.

**Usage** and **Cost**. These two pages show usage and cost data, which you can also query with the Usage and Cost Analytics API (beta). Anthropic meters the usage and reports it to Google Cloud in Claude Consumption Units, at $0.01 USD per unit.